Zoom for Claude, a connector in the Claude marketplace, lists five tools for files and notes. They are `create_new_file_with_markdown`, `get_file_content`, `hub_create_file_from_content`, `hub_get_file_content`, and `my_notes_get_note_content`. Two of the five names begin with `hub_`, one begins with `my_notes_`, and the remaining two have neither prefix. Two of the names contain "create" and three contain "get".